**Questions and Answers: Governance of AI Agents in Financial Institutions**

These answers reflect Anthropic's financial services guide to building autonomous AI agents.

*Where does compliance work begin?*
It begins in Technical Foundation, the first of four phases in the guide's timeline template. That phase covers Bedrock setup in a production VPC with security controls per FFIEC guidelines, Claude model access and testing, and MCP server deployment for 1-2 data sources. It should end with secure infrastructure meeting compliance requirements. The next phase, Pilot Development, should deliver a validated agent with documented performance metrics.

*What precedes a launch?*
Production Readiness, the third phase, includes an information security review, a model risk assessment (SR 11-7), business continuity planning and a controlled production release. Its outcome is an approved agent in production with monitoring. Scaling and Optimization follows, ending with multiple agents supporting business processes.

*How is governance handled at enterprise scale?*
When agent networks run complex workflows like automated compliance checks and continuous portfolio rebalancing, the guide advises aligning with model risk guidelines like SR 11-7, documenting everything and making decisions auditable.

*Who does this work?*
Three risk and compliance roles are suggested at 0.25 full-time equivalent (FTE) each: a model risk manager with SR 11-7 expertise, a compliance analyst who knows FINRA/SEC regulations and AI governance, and information security. They sit alongside business stakeholders, namely 1-2 FTE business analysts, 1 product owner and 0.5-1 training lead.

*What gets measured?*
Compliance scores are tracked together with operational errors and response times, and the guide says concrete ROI should be shown to secure continued investment.